**New to integration metrics here. LISI is a score, so higher is always better, right?**

That holds for only one of the two LISI scores. LISI stands for Local Inverse Simpson's Index, and the sysVI batch-correction reference in the scvi-tools skill (bio-research plugin, anthropics/knowledge-work-plugins) reads its two versions in opposite directions. According to that reference, a higher batch LISI means better mixing of systems, where a system is a technology or study such as 10x or Smart-seq2. A lower cell type LISI means better preservation of cell types. When you compare two integrations, the better one by these measures has the higher batch LISI and the lower cell type LISI.